**I assumed `updated_at` on my Bedrock agent tells me when the agent last ran a task. Is that right?**

No, it describes the agent's definition and not its activity. On a Managed Agents agent object on Amazon Bedrock (beta), `updated_at` is a string in date-time format that says when this version of the agent was written.

Compare it with `created_at`, which is the moment when version 1 was created and which stays identical across all versions. In the example response of Create Agent (`POST /anthropic/v1/agents`), the new agent is at version 1 and both timestamps hold the same value:

```json
{
  "created_at": "2026-03-15T10:00:00Z",
  "updated_at": "2026-03-15T10:00:00Z",
  "version": 1
}
```